`zoom/zoomapps-customlayout-js` is the GitHub sample app that the Zoom plugin's immersive-mode example lists among its resources, at https://github.com/zoom/zoomapps-customlayout-js. Alongside it, the example links the Layers docs at https://developers.zoom.us/docs/zoom-apps/guides/layers-api/. Both accompany the plugin's guide to Zoom Apps SDK Layers API immersive mode, which builds custom video layouts in place of the standard gallery view.